"rulesync" is an open-source project that Classmethod, a Japanese cloud integrator, developed for its development workflows. According to Anthropic's customer story about the company, 99% of the rulesync codebase was implemented using Claude Code, the command-line coding tool that Classmethod had adopted for AI-driven development across its engineering teams.